**Should I reserve a few of the 25 thread slots for advisor calls when I plan how many subagents to use?**

No reservation is needed. A Claude Managed Agents (beta) session has a limit of 25 child threads, and advisor threads are exempt from it. When the primary thread consults its advisor model, the platform spawns a thread for that consultation, but the thread doesn't occupy one of the 25 slots.

This can look surprising, because advisor threads do appear in the session's thread list with the primary thread as their parent. If your own code counts children against the limit, leave out threads whose `agent` has the form `{"type": "advisor", "model": ...}`. The exemption covers thread count only: consultations still use tokens, billed at the advisor model's rates.